# Decision Guide: Diagnosing a Broken Rhythm

The Decision Tree Navigation skill in Anthropic's bio-research plugin names three common failure modes in how researchers split time between Level 1 (hands-on execution) and Level 2 (strategic evaluation). Its workflow has three phases: Phase 1 maps the decision tree, Phase 2 establishes a rhythm for switching levels and Phase 3 handles decision points at each major branch. This guide helps identify which failure mode applies.

**If you troubleshoot endlessly and never reassess the plan,** you are stuck in Level 1. Phase 3 gives an example of a way out, using a genetic screen that hits a wall. In place of more troubleshooting, it proposes three alternatives: repeating the computational analysis on a larger genome dataset, searching for similar folds with AlphaFold models, or printing and testing a larger candidate set now that DNA synthesis is cheaper.

**If you strategize brilliantly but never roll up your sleeves,** you are working only at Level 2. The weekly protocol below ends with a plan for hands-on work.

**If you switch levels randomly instead of deliberately,** you have no rhythm, which is what Phase 2 sets up.

Phase 2 includes the Level 2 weekly protocol, which runs in six steps:

1. Clear your head with a walk, coffee or change of scene.
2. Review what happened this week.
3. Ask what was learned.
4. Ask what should happen next.
5. Update the decision tree.
6. Plan next week's Level 1 work.